**Long ago I put an `allow` on `merge_pull_request` and it did nothing, so I left it in. Harmless?**

Review it before your devices update. In Claude Desktop 19.28495.1 or later on third-party inference, an `allow` in the local GitHub connector's `toolPolicy` that exactly names one of the seven irreversible tools takes effect, under the same rules that apply to the Microsoft 365 send tools. The seven are `merge_pull_request`, `push_files`, `create_or_update_file`, `delete_file`, `actions_run_trigger`, `pull_request_review_write`, and `delete_repository`. An exact-name `allow` that you set earlier becomes active when a device updates. To have Claude ask before every call, set the tool to `ask` ahead of the update. Auto mode needs separate attention, since from 19.39161.1 its tasks can call write tools without a prompt.